The CLAUDE.md of the "Ship Your First Managed Agent" workshop limits which files Claude Code may touch. Edits go to `agent.py` only, plus the optional prompt, memory-seed and skill files when the participant asks for a change. Four files are fixed: `provided.py`, `state.py`, `check.py` and `cleanup.py`. The `solutions/` directory is the answer key and must not be opened. Claude Code works instead from the stub comments and the installed `anthropic` package.